**Browser matrix recommendation in the Zoom plugin's Probe SDK notes**

The Probe SDK validation notes in the partner-built Zoom plugin for Claude recommend that developers keep a browser matrix in their own QA (quality assurance) docs and update it quarterly. The notes are in the GitHub repository anthropics/knowledge-work-plugins and were validated against the `zoom/probesdk-web` sample. This is one of their three recommendations, alongside an adapter layer for diagnostic report fields and a shared utility for normalizing renderer options.